**Rebuild, then fall back to plain requests**

A 404 carrying `thread_not_found` means the Claude Messages API cannot extend the conversation it was holding as a message thread (beta). The application takes the complete history that it saved itself, adds `system` and `tools` back, and starts over with `"thread": {"type": "create"}`, using the resulting response `id` as the next `previous_message_id`. That procedure is called a replay. The same error on the very next continue request suggests a conversation the API cannot store, perhaps because of its size, and the `thread` field should then be dropped for it.